# Error Codes in the Zoom Cobrowse SDK

The Zoom Cobrowse SDK supports collaborative browsing on the web, where a support agent and a customer share a browser session. A reference skill named `zoom-cobrowse-sdk` documents it. The skill belongs to the partner-built Zoom plugin for Claude, kept in the GitHub repository anthropics/knowledge-work-plugins. Its lookup index sorts the SDK's error codes into four categories.

**Session errors** form the largest group, with nine codes: 1001, 1002, 1004, 1011, 1012, 1013, 1015, 1016 and 1017. **PIN errors** take four numbers that fall between those: 1006, 1008, 1009 and 1010. Because the two groups interleave, a code's position in the 1000 range does not reveal its category. **Auth errors** and **service errors** each contain a single code, 2001 and 9999 respectively.

Within the session group, the skill gives 1001 the name SESSION_START_FAILED and 1011 the name SESSION_JOIN_FAILED. Code 1016 is NETWORK_ERROR. Its name lacks the SESSION prefix that the other eight carry, but the skill still files it with the session errors.

Two further session codes end in the same suffix. SESSION_CONNECTING_IN_PROGRESS is numbered 1002, near the start of the range, and SESSION_CANCELING_IN_PROGRESS is numbered 1017, the highest code in the group.

The two single-code categories sit outside the 1000 range. According to the skill, 2001 is TOKEN_INVALID, the one auth error, while 9999 is UNDEFINED, the one service error. Every code in the index links to its own entry in the skill's file `troubleshooting/error-codes.md`.